An agent that builds weekly sales decks worked until its developer told it to use the newest Python available. After that, the script could no longer import pandas. The cause lies in how Claude Managed Agents (beta) cloud sandboxes are stocked: common Python libraries are installed only for the default `python3` interpreter, which is Python 3.11. Versions 3.10, 3.12 and 3.13 are present without those libraries.

The pre-installed set includes NumPy, pandas and Matplotlib for data work, and openpyxl, python-docx, python-pptx and pypdf for documents. That covers reading the sales spreadsheet, charting it and writing the slides. The fix is to return to the default command:

```bash
python3 build_deck.py
```

This applies to `cloud` environments; a self-hosted sandbox has whatever your worker provides.